**I assumed that running Claude for Manufacturing's breakdown diagnosis off a CSV export would drop the technicians' written notes, since those are free text. Is that right?**

That assumption is mistaken. In the breakdown-diagnosis skill of Claude for Manufacturing, maintenance history survives without a CMMS (maintenance management system) connector, and that includes the free-text close-out notes technicians write when finishing a job. Those notes are a field on the work order record, so they export cleanly along with it. The skill calls this the important part of what survives: it ranks the close-out notes as its highest-value input, and for that reason says its core reasoning is intact when it works from an export.